Retryable errors in the Anthropic Ruby SDK, meaning the failures after which it sends a Claude API request again by default, are these:

- connection errors
- timeouts
- 408 Request Timeout
- 409 Conflict
- 429 Too Many Requests
- 5xx server errors

The status code does not always decide. If the response includes an `x-should-retry` header, whose value is `true` or `false`, the SDK obeys that header and sets the status aside.